**Reference skills and action skills in Claude Code**

Claude Code skills, which are markdown files containing knowledge, workflows, or instructions, can be reference skills or action skills. A reference skill provides knowledge that Claude uses throughout the session, and an API style guide is a typical case. An action skill tells Claude to do something specific. The command `/deploy`, which runs a deployment workflow, is an example of the action kind.